`default_config`, the object of default tool settings in an `agent_toolset_20260401` entry, accepts both `enabled` and `permission_policy`. This applies to Claude Managed Agents under the `managed-agents-2026-04-01` beta. The `enabled` key sets whether the built-in tools are on by default, and `permission_policy` sets the default policy for tool calls. The two keys can appear together in the JSON sent to `POST /v1/agents`:

```json
"default_config": { "enabled": true, "permission_policy": { "type": "auto" } }
```